The Google Cloud project behind a recipe-translation app was linked to the company's Anthropic organization in spring, meaning that an admin proved the company administers it. In autumn the team set up Claude Models on Google Cloud (Anthropic managed) in the same project, and the new Claude Platform organization isn't connected to the company's existing one.

A refresh of the linked cloud account handles this. It verifies the account again and links its new Claude Platform organization to yours. The same applies when Claude Platform on AWS is set up in an AWS account after linking. The team finds **Refresh** by opening the project on the Verification Portal's **Linked accounts** page; only AWS accounts and Google Cloud projects linked with the standard steps have it. You can't undo the resulting link yourself, so check for reasons to wait first, exactly as before linking an account.